To control the name and content type of a file uploaded to the Claude Files API from C#, construct the upload's `BinaryContent` yourself. A plain `Stream` or `byte[]` is also accepted, because the Anthropic C# SDK converts either one to `BinaryContent` implicitly, but the explicit form is where the name and type are set. Uploading through `client.Files` without a beta header requires SDK 12.41.0 or later.

```csharp
var content = new BinaryContent
{
    Stream = File.OpenRead("doc.pdf"),
    FileName = "doc.pdf",
    ContentType = new("application/pdf"),
};
```